**New here. Where do settings for the web tools go on a Claude Managed Agents agent, and what can I actually adjust?**

They go in the `configs` array of the `agent_toolset_20260401` toolset, in the entries named `web_search` and `web_fetch`. Like other entries in Claude Managed Agents (beta), these take `enabled` to switch the tool on or off and `permission_policy` to control whether calls run without confirmation, require confirmation, or are evaluated by the server. The two web entries accept three further kinds of settings:

- domain lists, which control the sites the tools can reach
- a cap on fetched content
- a search location, which localizes search results

On Amazon Bedrock, the web fetch and web search tools are not available.